Oskar has already approved the handful of tools his code-review sessions need. He wants Claude Code to use those, read the project, and treat everything else as a no instead of stopping to ask him.

Setting Claude Code's `permissions.defaultMode` to `"dontAsk"` starts new sessions that way:

```json
{
  "permissions": {
    "defaultMode": "dontAsk"
  }
}
```

In this permission mode, Claude Code auto-denies every call that would otherwise prompt. File reads inside his working directories, other actions that need no approval, and pre-approved tools still run.

Oskar should know two exceptions. Reads from network paths are excluded from what still runs, which matters if part of his project sits on a network share. Also, a mod he installed can still approve some of the calls that would be denied. Cloud sessions don't honor `dontAsk` from this key; they honor only `acceptEdits`, `plan`, `default`, and `auto`.